**Is there a Harness plugin for Claude, or would I have to build an integration myself?**

There is one already. Harness is listed as a plugin in the Claude marketplace, at claude.com/marketplace/plugins/harness, under the tagline "Build, Ship and Secure your apps on Harness Platform." The listing page has an "Add to Claude" link. It describes a plugin through which Claude acts directly on Harness in conversation, and it names 11 tools, including harness_execute and harness_diagnose.